The Get Plugin Version endpoint of the Claude API (`GET /v1/organizations/plugins/{plugin_id}/versions/{version}`, Claude Enterprise organizations only) has a rate limit of 300 requests per minute. The limit applies to the organization in which the key was created. When a key has no organization of its own, it applies to the parent organization. The allowance is not reserved for this endpoint: all Plugins API `GET` requests and validation requests share it.